Revoking a Zoom user's SSO token is done with DELETE on `/users/{userId}/token`, an operation named `userSSOTokenDelete`. Getting a user's token uses GET on that same path and is named `userToken`. A ZAK has a path of its own: GET `/users/me/zak`, summarized as "Get the user's ZAK" and named `userZak`. All three belong to the Zoom Users API and are listed in the reference file of the Zoom plugin for Claude in anthropics/knowledge-work-plugins.